Before choosing where an agent's code will execute, a film post-production shop lists what it needs. One item is that the agent picks up the color-grading and export procedures committed to the shop's GitHub repository. That item bears on the sandbox choice in Claude Managed Agents (beta).

Procedures kept in a repository's root `.claude/skills` directory are repository skills, found by a scan at session start when the session mounts the repository through a `github_repository` resource. This discovery runs in cloud sandboxes. Self-hosted sandboxes don't support GitHub repository resources, so a self-hosted session has no such mount to scan. To load the procedures directly from GitHub, the shop creates its sessions in a cloud sandbox, leaves the agent's `read` tool enabled as it is by default, and mounts only a repository it trusts, since skills load without a review step.